**Q: I don't run a business or anything, I just mail a package now and then. Who is the Shippo plugin for Claude actually meant for?**

You fall within its stated audience. The Shippo plugin's Claude marketplace listing presents it as being for two groups: people who run a store and people who just need to send a package. In the listing's words, "Whether you run a store or just need to send a package, Shippo turns a pile of carrier accounts into one simple conversation." The claim there is that many separate carrier accounts become a single conversation in Claude, for an occasional sender as well as for a store owner.